`priority` is an optional number in the `Annotations` type of the Model Context Protocol (MCP) 2026-07-28 schema. It describes how important the annotated data is for operating the server. A value of 1 means "most important" and indicates that the data is effectively required. A value of 0 means "least important" and indicates that the data is entirely optional.

```json
{ "priority": 1 }
```